**Tracking down a bad setting on a Kubernetes install of self-hosted Managed Agents**

To learn which setting a self-hosted Claude Managed Agents server objects to, read its log before restarting anything. A Kubernetes deployment exposes it this way:

```
kubectl -n cma-server logs -l anthropic.com/role=server --tail=-1 --prefix
```

Look for known error text, for example `console.url carries a path` or `must be one plain email address`. When the suspect is a mail setting, there is a second tool that shows the same mail messages: the `check-mail` command. Finish every fix with a server restart.